At a publishing house, the developers of an e-reader app sign in to Claude Code as claude.ai users, and the company is a Claude Enterprise organization. A tooling engineer is asked to chart their activity. She has drafted a request for an Admin API key and plans to call `/v1/organizations/usage_report/claude_code`.

Her plan targets the wrong API and the wrong key. That endpoint is the Claude Code Analytics API, which belongs to the Admin API and whose records cover only usage authenticated against a Claude Console organization. For Claude Enterprise organizations, the Claude Code activity of claude.ai users is reported by the Claude Enterprise Analytics API.

The credential changes along with the API. The Claude Enterprise Analytics API uses an Analytics API key instead of an Admin API key, so an Analytics API key is what she should request.